A reviewer at a subtitle-translation startup notices that a colleague's new script fetches an agent without naming any beta version, and flags the line as a bug because agents are still in beta.

The line is correct as written. In the `ant` CLI for Claude Platform, beta resources, including agents, sessions, deployments and environments, sit under the `beta:` prefix. Each command there attaches the `anthropic-beta` header appropriate to its resource, so this is complete:

```bash
ant beta:agents retrieve --agent-id agent_01...
```

A `--beta <header>` flag does exist, which may be what the reviewer had in mind. Its only purpose is to override the header that `ant` picks by default, for example when the team wants to opt into a different schema version. Routine beta commands leave it off.